An engineer building a garden shed configurator moved its PHP backend from Claude Opus 5 to Claude Opus 5.6. She now wants deeper reasoning on the materials list and looks for a place to enter a larger number of reasoning tokens.

No such number applies here. On Claude Opus 5.6, Claude Sonnet 5.6 and Claude Opus 5.5, thinking is always on and a thinking budget returns a 400. Depth is governed by effort, a level set through the `outputConfig:` argument of `$client->messages->create(...)` in the Anthropic PHP SDK.

The migration itself changed her setting. Claude Opus 5 defaults to effort `high`, while Opus 5.6, Sonnet 5.6 and Opus 5.5 default to `medium`. A request that never named an effort went from `high` to `medium` with the new model, so getting `high` on Opus 5.6 requires setting it explicitly in `outputConfig:`.